Editing files inside a linked git worktree from a background session that has not itself moved into a worktree was allowed in Claude Code v2.1.251. The change covered both Claude and any subagents it spawns there. Background sessions are the terminal-free Claude Code conversations listed in agent view, the research-preview screen that the `claude agents` command opens.